The `supplier-quote-request` skill in Claude for Manufacturing gives Claude a firm limit on restricted data: "Do not assess eligibility." Whether a given supplier may receive controlled technical data is, according to the skill, a compliance determination with a named owner at the plant. The skill defines its own role narrowly, as noticing the restricted data, stopping, and routing the matter to that owner.